A partnerships manager returns from leave unsure whether anyone on her team asked for Verified status in the Claude directory, or whether a teammate followed up on an appeal while she was away. Asking around has produced conflicting answers.

The Compliance API can settle it, because cases in the Claude directory leave entries in the activity feed at `GET /v1/compliance/activities`. The type `claude_directory_case_created` is recorded when a member of the organization opens a case, such as a request for Verified status or an appeal of a directory decision. The type `claude_directory_case_replied` is recorded when a member replies to one of the organization's open cases.

```http
GET /v1/compliance/activities?activity_types[]=claude_directory_case_created&activity_types[]=claude_directory_case_replied
```

Both types describe actions by the organization's own members. Results are paginated, and paging continues until `has_more` is `false`.